**`requires_action` and the timing of `agent.mcp_elicitation` (Managed Agents on Amazon Bedrock, beta)**

`requires_action` is the `stop_reason.type` on the `session.thread_status_idle` event of a thread that waits for a person to answer an MCP server's request. The same event lists the elicitation's id in `stop_reason.event_ids`. Handle the `agent.mcp_elicitation` event the moment it arrives. Holding off until `session.status_idle` is a mistake, because that event comes only once every thread in the session is idle.